**API focus areas in the Zoom plugin's macOS reference map**

The Zoom plugin's macOS reference map, part of the plugin's video-sdk skill in anthropics/knowledge-work-plugins, has a list headed "API areas to focus on" for the Zoom Video SDK on macOS. Four areas appear in it. Session context and lifecycle is listed first, followed by video, audio and share helpers. The third is delegate/event callback contracts, and the last is chat/command and auxiliary helpers.